**A message's `created_at` field**

`created_at` on a message in the Claude Compliance API's Get chat messages response is the message creation timestamp, given as a date-time string. Its meaning depends on who produced the message. On a human message it records when the person sent it. On an assistant message it records when the assistant completed the last content block.